# The unpause request, annotated

On a self-hosted Claude Managed Agents server, a paused agent returns to work through one HTTP request:

```bash
curl "$ANTHROPIC_BASE_URL/v1/agents/agent_local_011CYm1BLqPXpQRk5khsSXrs/unpause" \
  -sS \
  --fail-with-body \
  -X POST \
  -H "x-api-key: $ANTHROPIC_API_KEY" \
  -H "anthropic-version: 2026-10-21" \
  -H "anthropic-beta: managed-agents-2026-04-01"
```

**The host.** `$ANTHROPIC_BASE_URL` is your own server. Use it for this request and for any example that you adapt, because a request to `https://api.anthropic.com` carries your token or your server's key to Anthropic.

**The timing.** Send the request after the agent's `status.type` reads `paused`. An earlier unpause lets a worker run an open tool call with no message from your client, or lets the agent answer an earlier message.

**The response.** You receive the agent with a `status.type` of `active`.

**What waits.** The agent's own sessions hold until they get a message or the answer to an open call. Custom tool calls and calls that need approval can still be open, since they can stay open at `paused`. Workflow runs that paused along with the agent also remain paused, and the paused time counts toward their time limits. A run continues when you send its session a message asking the agent to resume it.

**What doesn't wait.** Three things can begin work with no message:

- A coordinator's session, which uses the agent as a subagent, can run the agent's work at once.
- Scheduled deployments start sessions again, so pause or archive the unwanted ones beforehand.
- A workflow run that ends, for example at its time limit, can start a turn. To prevent this, end each session's runs before unpausing and wait until they leave the list of open runs.